**Which technical indicators can Twelve Data compute in Claude?**

The Twelve Data connector for Claude can calculate 100+ technical indicators, which are calculations on market data used in chart analysis. Ten are named in its Claude marketplace listing: RSI, MACD, Bollinger Bands, EMA, SMA, ATR, Stochastic, Ichimoku, SuperTrend and VWAP. The listing closes that list with "and more," so those ten are a sample of the full set. Among the connector's tools is one called `get_technical_indicator`. You can ask for an indicator in plain English, and the connector selects the endpoint and builds the parameters automatically.